**Does RocketReach's company lookup in Claude only work if I have the company's web domain?**

No, a domain is only one of four ways in. The enrich-company component of the RocketReach plugin for Claude Code and Cowork looks up a company profile by name, domain, LinkedIn URL or ticker symbol. So a company name alone, or a stock ticker, is an accepted starting point. The Claude marketplace listing describes what comes back as a complete company profile, which includes the domain, employee size, location, revenue, industry and other firmographic data, meaning descriptive facts about the company. If you start from a name or ticker, the domain is therefore part of the answer.